**Q: As an academic investigator running my own study, will I find that the clinical-trial-protocol skill covers INDs like mine? I'd guess there's a resource specifically for that.**

A: Your guess is right. Among the IND (Investigational New Drug) resources in the clinical-trial-protocol skill from Anthropic's anthropics/healthcare repository is an FDA document on sponsor-investigator INDs, listed for academic/investigator INDs. The IND Process category has six entries in all. The other five are 21 CFR 312, an IND overview, IND content and format for preparing a submission, IND safety reporting requirements, and guidance on determining when an IND is required. If your product is a biologic, the CBER IND guidance is listed in a different place, under the BLA (Biologics License Application) pathway.